# Version requirements in the December 2026 Claude for Government releases

Several Claude for Government changes depend on the version of the app that a member runs.

**Newer than Claude Desktop 18.57950.** Release 2026.12.09.1 added **Inline visualizations** under **Config > Product availability**, which lets Claude draw charts, diagrams, and question forms. It also added **SharePoint lists and page publishing** and **Sharing links** to the **Microsoft 365** card under **Config > Integrations**. All of these are off by default. Version 18.57950 and earlier neither draw the visualizations nor have the tools.

**Claude Desktop 19.28495.0 or later.** Three changes in release 2026.12.16.1 start here:

- Inline visualizations was extended to the charts that Claude draws in Code on macOS and Linux.
- Chat and Cowork began running a safety check on shell commands even with Auto mode off, and Claude skips any command that the check flags.
- Approvals for the Microsoft 365 connector in Chat and Cowork, outside Auto mode, gained **Allow for this task**. It lets Claude repeat the same kind of action, such as deleting files, for the rest of the task without asking again. Sending email or Teams messages and changing calendar events or automatic replies still prompt every time.

**Claude Desktop 19.56994.0 or later.** Release 2026.12.22.1 added warnings in Chat, Cowork, and Code for a member who is nearing the 5-hour or 7-day usage limit.

**Claude Code 2.1.340 or later.** Release 2026.12.16.1 improved the sending of large chats over slow connections. Claude Code setups that use a web proxy or custom certificates are excluded from the improvement.